**Using "always allow" to prevent stalls**

"Always allow" is the answer to a permission prompt that lets future runs of a Claude Code Desktop scheduled task skip most of those prompts. After creating a task, click **Run now**, watch for prompts, and select it for each one. The saved approvals can be reviewed and revoked from the task's detail page. File edits in the task's folder are an exception: choosing "always allow" there moves only the current session to **Accept edits**. For edits, set the task's permission mode to **Accept edits**.